Seeing the word `SKIP` in diagnostic output, a site engineer at a solar installer assumes that the important test never ran. The engineer has just pointed the company's MCP tunnel in Claude Enterprise at an HTTP forward proxy and run the tunnel client's `doctor` command, which shows how the client connects to Anthropic.

`SKIP` at the start of a `path` line is normal. The `path` lines start that way because the `auth` check is the one that tests the connection.

To read the output, find the two `relay.anthropic.com` hostnames. The check passes when each of them has both of these:

- a `path` line that names the forward proxy
- an `auth` line that starts with `OK`

One hostname meeting both conditions isn't enough. If the check doesn't pass, stop, fix the cause, and run `doctor` again, leaving the direct route to Anthropic open in the meantime.